`client.skills.delete()` is the Python SDK method that removes a custom Agent Skill through the Claude Skills API. An Agent Skill is a folder of instructions, scripts and resources that extends what Claude can do. The method takes the Skill's ID as `skill_id`, and its effect reaches past the Skill record: every version of that Skill is deleted along with it.

```python
client = anthropic.Anthropic()

client.skills.delete(skill_id="skill_01AbCdEfGhIjKlMnOpQrStUv")
```